A doctoral student in cell biology is drafting a literature review and wants to see recent work that has been posted online but has not yet gone through peer review. She already uses Claude and would like it to work with those early papers directly.

The bioRxiv Connector covers this need. It is listed as "bioRxiv" in the Claude marketplace on claude.com, with the description "Access bioRxiv and medRxiv preprint data". A preprint is a research paper posted before peer review, and bioRxiv and medRxiv are two servers that host such papers in the biological and medical sciences. The connector gives Claude access to both servers.

To get it, she opens the listing at https://claude.com/marketplace/plugins/biorxiv-connector and selects "Add to Claude", which opens in a new tab.